`concurrent_membership_change` comes with HTTP status 409 from the Claude API's Remove User endpoint, `DELETE /v1/organizations/users/{user_id}`. The code signals that a different change to the organization's members is still in progress. The caller should retry the request once that other change completes. It is found in the response body as the value of `error.details.error_code`.